**Our gateway isn't public yet, but I'd like to set it up in Claude Tag today. Is there a way past the connection check, and can I run it afterward?**

Yes to both. In the **Connect a gateway** dialog of Claude Tag's Federated agent access, select the **Skip the check** option, enter a **Reason for skipping**, and click **Connect without the check**.

Skip only if the gateway can't be reached from the internet yet or can't accept a token for your **Control subject** yet. Never skip when the gateway might accept tokens for a subject outside your organization; fix that first. The address itself must still be a public one, because the console can't register a private address even with the check skipped.

To run the check later, remove the gateway and connect it again.